Two colleagues signed in to the same self-hosted Claude Managed Agents console, the server's web interface, can see different lists. One sees everything on the server and is an administrator. The other sees every environment, yet only the agents, sessions, vaults, memory stores, and skills made under that person's own sign-in, which is the view for the `developer` or `user` role. As in the API, the deciding factor is the role.